# Reference card: IAM actions under `/v1/compliance`

Claude Platform on AWS maps its compliance routes to five actions in the `aws-external-anthropic` namespace. One serves the Activity Feed and four serve the Safety Cases API.

| Route | Action |
| --- | --- |
| `GET /v1/compliance/activities` | `ListComplianceActivities` |
| `GET /v1/compliance/review/cases` | `RevealAccountComplianceReviewCases` |
| `GET /v1/compliance/review/cases/{id}` | `RevealAccountComplianceReviewCases` |
| `GET /v1/compliance/review/notices` | `RevealAccountComplianceReviewNotices` |
| `GET /v1/compliance/review/items/{id}` | `RevealAccountComplianceReviewItem` |
| `POST /v1/compliance/review/cases/{id}/respond` | `RespondToAccountComplianceReviewCase` |

**Activity Feed.** This part of the Compliance API is the organization-wide audit log, and access transparency events appear in it. Requests to the route fail with an error if the Compliance API has not yet been set up for the organization.

**Safety Cases API.** Teams use it to review messages that were flagged by automated safety monitoring. Two of its actions deserve particular attention:

- `RevealAccountComplianceReviewItem` is the sole action that permits reading the prompts and responses of flagged messages. The cases and notices actions do not authorize that content.
- `RespondToAccountComplianceReviewCase` is the only one of the four on a `POST` route. Responding to a Safety Case closes it.

**Reach of a Safety Cases grant.** All four actions are account-scoped and are written with `Resource: "*"`. No policy can confine them to the cases of a single workspace or a single region, so they belong only with principals trusted to handle every Safety Case and flagged message in the organization.